**The Four Steps of the Engineering Plugin's Debug Skill**

The Engineering plugin in Anthropic's knowledge-work-plugins GitHub repository includes a debug skill, invoked with the slash command `/debug`. Its purpose is to run a structured debugging session that finds and fixes issues systematically. The session moves through four steps in order: reproduce, isolate, diagnose, and fix.

Reproduction comes first. In this step the skill has Claude establish how the expected behavior differs from the actual behavior and identify the exact steps that reproduce the problem. It also determines scope, which the skill frames as two questions: when did the problem start, and who is affected?

Isolation is the second step. Here the work is to narrow the problem down to a component, service, or code path. Recent changes are checked, specifically deploys, config changes, and dependencies, and logs and error messages are reviewed.

Diagnosis follows. The third step consists of forming hypotheses and testing them, tracing the code path, and identifying the root cause. The skill words this last goal as "Identify root cause (not just symptoms)", so describing the visible failure does not complete the step.

The fourth step is the fix. Claude is directed to propose a fix together with an explanation, to consider side effects and edge cases, and to suggest tests that prevent regression, meaning the return of the same bug later.

Each of the four steps carries three tasks, giving twelve in all. The first two steps establish what is wrong and where it lies, and the last two explain why it happens and what to change.